During a code review, Devendra notices that a colleague's Ruby weather server announces that it offers prompts, resources and logging. The code contains two tools and nothing else, so the announcement puzzles him.

This is the default behavior of the Model Context Protocol (MCP) Ruby SDK. Unless told otherwise, the gem advertises prompts, resources and logging in addition to tools. The `capabilities` argument of `MCP::Server.new` is how a server tells clients what it offers, and a server that has only tools should list only tools:

```ruby
server = MCP::Server.new(
  name: "weather",
  version: "1.0.0",
  tools: [GetAlerts, GetForecast],
  capabilities: { tools: {} }
)
```

With `capabilities: { tools: {} }` in place, connected clients are told about tools and nothing more. Devendra asks his colleague to add that one line.